**Avoiding missed notifications when an MCP App starts**

An MCP App UI in a Claude conversation can miss its first tool-input and tool-result notifications if it handshakes with the host before its handlers are in place. The safe order in the MCP Apps SDK's JavaScript browser client puts the handshake last:

1. Create the client with `const app = new App({ name: "Dice View", version: "1.0.0" })`.
2. Assign a function for the tool's `arguments` to `app.ontoolinput`.
3. Assign a function for the result that the host pushes to `app.ontoolresult`.
4. Call `await app.connect()`, which carries out the handshake.